**Q: Experienced Terraform user here. My usual move for a stubborn IAM grant is taint or `-replace`. OK on the bucket that Claude's setup file made? Can I strip `prevent_destroy` too?**

Skip all of those on this bucket. When `customer-bucket-setup-gcs.tf` manages your Google Cloud customer-owned storage for Enterprise Frontier Safeguards (beta), keep `prevent_destroy` in the file. Also, never run `terraform taint` or `terraform apply -replace=...` against a grant.

These are among the changes to avoid because modifying what the file created can lose data or end Anthropic's access to your bucket. If an apply or the Claude Console's **Test setup** fails and no specific fix is listed for that failure, apply again from the same folder using the same values.